Finding one's way around a Java project often means looking up a type, tracing which methods call which, or viewing an outline of the code. For Claude Code, those tasks correspond to type search, call hierarchy, and code outline, the navigation features listed for the marketplace plugin that integrates the Eclipse JDT Language Server: Java LSP (Eclipse JDT.LS).